**Which organizations can block connectors through the API**

Whether an organization can block a directory connector through the Claude API depends on its type. A Claude Enterprise organization can, unless it has HIPAA readiness enabled. A Claude Platform organization, also called a Claude Console organization, cannot. These limits apply to the blocking endpoint, Set Connector Request Block, because they apply to the whole API that contains it: the Connectors API, which is in beta.